A solo developer maintains a podcast show-notes agent on Claude Managed Agents. Her deploy script is the only thing that ever edits it, yet the script first fetches the agent just to copy a number into the update request.

That number is the `version` field, and on July 22, 2026, it became optional when updating a Claude Managed Agents agent. An update that omits `version` is applied unconditionally, so her script can skip the fetch.

Supplying `version` still has a purpose. It gives optimistic concurrency, meaning that the update is checked against the agent's version and a mismatch returns a 409 error. If a co-host later starts editing the agent too, an unconditional update would go through without that check. At that point the script should send `version` again and treat a 409 as the sign of a mismatch to resolve.